**Q: My own camera works in my Zoom Video SDK web app, but the other participant's video never appears. How am I supposed to render it?**

"Why is remote video not showing?" is one of the common asks in the Zoom plugin's Video SDK forum-questions reference, in Anthropic's knowledge-work-plugins repository, along with "How do I render self-view / peer video?" Its answer pattern emphasizes event-driven rendering: your code listens for SDK events, such as `user-added` and `peer-video-state-change`, and renders in response to them. Those two are examples, and the reference's list is open-ended. The reference also says to prefer `attachVideo()` and `detachVideo()` where they are supported, and it names Web as that case, which fits your app.